**Two ways uncommitted work gets discarded in Claude Desktop's Code tab**

Untracked files in a session's Git worktree, its isolated copy of the project, can be deleted silently. This applies when they are the only changes and a pull request opened by Claude in that session has merged. Committing the files worth keeping before the merge protects them. The other route to losing work involves a prompt: Claude Desktop may ask about uncommitted changes as the session is archived. Canceling lets you commit first, while the option that throws the changes away is labeled **Archive anyway**.